**Per-project activity for one day in Claude analytics**

Per-project activity for a given day is available from two places among the Claude API's beta Organization endpoints, and both page through results with a cursor. A `GET` to `/v1/organizations/analytics/projects` is the operation called Get Project Usage. The longer path, `/v1/organizations/analytics/apps/chat/projects`, also takes a `GET` and is documented under the name Get Chat Project Usage.